`inferenceModels` lists the models that Claude Desktop on third-party (3P) offers, and it also sets the pool for automatic model switching in version 20.10192.0 or later. To keep work in one region, list only model IDs for that region, for example only `eu.anthropic.` IDs. With mixed regions, work whose model leaves the list can move to an ID matching the first entry's region or to the default model, and work on a `global.anthropic.` model can move to any listed ID. The app doesn't ask the user before switching.